# How to begin a review with the handbook-updates skill

These steps describe how the handbook-updates skill in Anthropic's employment-legal plugin directs Claude to open a review of a proposed employee handbook change.

**Settle the matter context.** The skill has Claude check `## Matter workspaces` in the practice-level CLAUDE.md. If `Enabled` is `✗`, which is the default for in-house users, the work proceeds on practice-level context and the matter machinery stays invisible. If workspaces are enabled and no matter is active, Claude is told to ask: "Which matter is this for? Run `/employment-legal:matter-workspace switch <slug>` or say `practice-level`."

**Work inside the active matter.** With workspaces enabled, Claude's instructions are to load that matter's `matter.md` for matter-specific context and overrides, and to save outputs here:

```
~/.claude/plugins/config/claude-for-legal/employment-legal/matters/<matter-slug>/
```

Another matter's files are never to be read unless `Cross-matter context` is `on`.

**Describe the change.** Step 1 of the workflow needs three answers: which section is changing, what the new language says, and why. The reasons the skill names are a legal requirement, a policy decision or cleanup.

**Review the diff.** In Step 2, Claude is to read the handbook section as it stands and display the difference, with removed text marked `-` and added text marked `+`:

```diff
- [old language]
+ [new language]
```

**Continue through the analysis.** The workflow has five steps in total. After the change and the diff come the search for cross-references, the assessment of state supplement impact, and the promise check for reduced benefits.